**Q: Just checking my understanding: the legal-clinic profile stores our student turnover timing because the onboarding and handoff commands depend on it, correct?**

Correct. The practice profile, the CLAUDE.md file that the `cold-start-interview` skill writes for the legal-clinic plugin in anthropics/claude-for-legal, has a Semester section recording when students turn over. That timing lets `/ramp`, the student onboarding command, know when it will be needed. It also lets `/semester-handoff`, which builds per-case transition memos for the incoming cohort, know when it will be triggered. A separate part of the profile, Handbook path, supports `/ramp` in another way: it records where the ingested clinic handbook lives so that `/ramp` can read it.